The ap-processor skill in Anthropic's small-business plugin illustrates its coding rules with two made-up bills. The first, Ferguson invoice 88231 for USD 3,417.02, raises no question because vendor history and printed line references agree. Lines marked "Maple St" go to Materials for that job, consumables go to Shop Supplies as overhead, and freight of USD 241.02 follows the materials it carried to Maple St. The second is a USD 8,900 first bill from a new sheet-metal fabricator, reading only "fabrication per quote." It goes to the owner with a proposed code of Subcontractor and a note that the vendor has no history.